**Questions and answers: running the MCP tunnel setup component after install**

These answers cover MCP tunnels for Claude Platform (research preview) deployed with Docker Compose and programmatic access, where the setup component runs as the `setup` service.

*Why is `--token-version` edited in `docker-compose.yaml`?*
Storing the number in the file keeps the new value in place for later runs of the setup component, which a command-line argument wouldn't do. The number must change, for instance from `--token-version=1` to `--token-version=2`, because the setup binary declines to rotate the tunnel token when it sees the same value.

*Which variables does a rotation run need?*
Always export `ANTHROPIC_FEDERATION_RULE_ID` (an `fdrl_...` value), `ANTHROPIC_ORGANIZATION_ID` and `ANTHROPIC_IDENTITY_TOKEN`. The identity token has to be minted again, since the one used at install will have expired. Add `TUNNEL_ID` (`tnl_...`) only when you set it during install, and add `ANTHROPIC_WORKSPACE_ID` (`wrkspc_...`) when your federation rule is workspace-scoped.

*Is there a credential to clean up afterward?*
No API token needs revoking. The component authenticates with Workload Identity Federation.

*How can the same service renew certificates?*
Arguments placed after the service name override its `command`, which holds the `init` arguments, while the `entrypoint` is kept. This line therefore executes `/setup renew-cert --output=dir:/data`:

```bash
docker compose run --rm setup renew-cert --output=dir:/data
```

*Can renewal run on a timer?*
Yes. Add `--renew-before=720h`, and the command does nothing while the server certificate still has more than 30 days of validity. That makes repeated runs on a fixed schedule safe.